The "Your own server certificate" option for a Claude Enterprise MCP tunnel calls for a certificate authority (CA) dedicated to the tunnel. The risk is impersonation of the tunnel stack's proxy (`mcp-proxy`). Anyone who holds one of the tunnel's connect tokens can pose as your proxy if they can also get a certificate for your tunnel domain from your CA.